The head of platform at an investment firm is asked by colleagues whether the firm is the right kind of applicant to team up with Anthropic. The firm backs AI-native companies from their earliest rounds to later ones. Some of those companies already build on Claude, while others have only said that they want to start.

Anthropic describes who should apply to the Anthropic VC Partner Program, its partnership program for venture capital (VC) firms: "Venture capital firms that invest in AI-native startups across stages, with portfolio companies already building on or eager to adopt Claude." Portfolio companies are the startups that a firm has invested in. The description covers both groups in this firm's portfolio, the current builders and those eager to adopt Claude, and it matches the firm's investing across stages. The firm fits the intended audience and can apply at https://claude.com/contact-sales/vc-partner, although Anthropic alone decides eligibility.